# Decision guide: can Claude Tag connect to this service?

Answer these questions in order before planning a Claude Tag connection.

**1. Where do your sessions run?**
In an Anthropic-hosted environment, every request to your services comes from Anthropic's published outbound IP addresses and uses HTTP or HTTPS. Behind a self-hosted Agent Proxy, a proxy your organization runs, the requests it forwards come from your own network. That isn't true of all traffic, however: some requests, including GitHub traffic the proxy relays, still originate on Anthropic's network. The remaining questions apply to Anthropic-hosted environments.

**2. Is the service reachable from the internet?**
- *Yes, openly:* continue to question 3.
- *Yes, behind an IP allowlist:* this is acceptable once Anthropic's outbound addresses are on the list.
- *No, it lives only on a private network:* it can't be connected from an Anthropic-hosted environment. Private networking options such as VPC peering and PrivateLink are unsupported, so they don't offer a way around this.

**3. Which protocol does it accept?**
- *HTTP or HTTPS:* it can be connected.
- *Only something else, such as SSH or a database's own wire protocol:* Agent Proxy won't carry that traffic. The remedy is an HTTP API placed in front of the service.

A database that accepts only its native protocol and sits only on a private network fails both tests. It needs an HTTP API, and that API must accept traffic from the internet, restricted by IP allowlist if you prefer.